Legistry's connector for Claude handles trade filings (Gewerbemeldungen) for German GmbH and UG companies. Claude can fill out trade registrations (Gewerbeanmeldung), re-registrations (Gewerbeummeldung) and deregistrations (Gewerbeabmeldung) and send them for signature. The tool list includes `create_gewerbeanmeldung`, `create_gewerbeummeldung`, `create_gewerbeabmeldung` and `create_gewerbeanmeldung_unterzeichnung_link`. Claude asks the user's permission before sending a signature link.